`retrieve_advanced`, the Python hybrid search function in the Claude Cookbook guide "Enhancing RAG with contextual retrieval" (September 13, 2024), orders chunks after fusing semantic and BM25 rankings. The sort is descending on the fused score, with `doc_id` (`x[0]`) and then `original_index` (`x[1]`) as tie-breakers. Scores are then overwritten with the reciprocal of the final rank, and the first `k` chunks are returned.

```python
sorted_chunk_ids = sorted(
    chunk_id_to_score.keys(), key=lambda x: (chunk_id_to_score[x], x[0], x[1]), reverse=True
)
for index, chunk_id in enumerate(sorted_chunk_ids):
    chunk_id_to_score[chunk_id] = 1 / (index + 1)
```